Thinking and tool choice handling can stay as written when Messages API code leaves Claude Opus 5.5 for Claude Fable 5.2. The two models follow the same API and tool use patterns, think adaptively at all times, and answer forced tool choice with a 400 error. Code on Claude Opus 5.6 follows most of the same migration steps, after a few that differ, and that model matches Claude Opus 5.5 in prices, rate limits and default effort. For it, the Python model string changes like this:

```python
model = "claude-opus-5-6"  # Before
model = "claude-fable-5-2"  # After
```